**Device Line Keys scopes in Zoom Phone**

Device Line Keys is a group of two Zoom Phone endpoints in the granular OAuth scopes reference of the partner-built Zoom plugin in anthropics/knowledge-work-plugins. Both endpoints list a scope with no suffix in addition to the `:admin` and `:master` variants, so each has three forms.

```
# Get device line keys information
phone:read:device_line_keys
phone:read:device_line_keys:admin
phone:read:device_line_keys:master

# Batch update device line key position
phone:update:device_line_keys
phone:update:device_line_keys:admin
phone:update:device_line_keys:master
```